**Q: I'm new to administering our organization on the Claude platform. We want to say no to a connector that several people asked for, and ideally stop the requests from coming back. Can the API do that?**

It can do both. The beta Connector Requests API has a Deny Connector Request endpoint, which denies the organization's Connector Request for one directory connector:

```
POST /v1/organizations/connector_requests/{directory_connector_id}/deny
```

Calling it denies every member who is waiting on that connector. Stopping future requests depends on `block`. With `block`, the connector is also blocked, so that members can no longer ask for it. For your case, deny with `block`: the waiting members are denied and the connector is closed to further requests.